**Enforce verdicts: two conditions that keep it off**

**Enforce verdicts** is the switch that makes Claude Enterprise Inference hooks start contacting the organization's AI security server. Two things hold it in the off position. First, turning on **Allow for your organization** always forces it off, including for a configuration where enforcement had been on earlier. Second, it remains off and carries a **Requires endpoint** badge for as long as no endpoint has been saved. Allowing the feature therefore never begins inspection on its own.